Priya builds an AI assistant for architects that connects to many third-party servers. She keeps a spreadsheet of which version and features each one supports, and it is always out of date.

In the Model Context Protocol (MCP, version `2026-07-28`), her client can ask. Every MCP server must implement the `server/discover` request, through which it advertises its supported protocol versions and capabilities. Clients may send it ahead of any other request, though they aren't obliged to:

```json
{
  "jsonrpc": "2.0",
  "id": 1,
  "method": "server/discover",
  "params": {
    "_meta": {
      "io.modelcontextprotocol/protocolVersion": "2026-07-28",
      "io.modelcontextprotocol/clientInfo": {
        "name": "example-client",
        "version": "1.0.0"
      },
      "io.modelcontextprotocol/clientCapabilities": {
        "elicitation": {}
      }
    }
  }
}
```

The result includes `supportedVersions`, for example `["2026-07-28"]`. The response is typically cacheable, so Priya's client can reuse it instead of repeating discovery for each request.